Someone who wants market intelligence or help sourcing technology inside Claude, backed by live IDC data and with sources cited, can add a plugin built for that purpose. An IDC subscription is a condition of using it. The plugin is called IDC Quanta, and its page in the Claude marketplace is at claude.com/marketplace/plugins/idc-quanta.